**Can I get daily cost split by workspace, model, tier, geo and token type in one call?**

Yes. The beta Usage and Cost Analytics API accepts all seven of these dimensions in a single cost request. With the Python SDK, which sends the beta header and fetches further pages for you:

```python
client = anthropic.Anthropic()

rows = client.beta.organization.analytics.cost.list(
    starting_at="2026-09-01T00:00:00Z",
    ending_at="2026-09-08T00:00:00Z",
    time_bucket_width="1d",
    group_by=[
        "workspace_id",
        "model",
        "service_tier",
        "context_window",
        "inference_geo",
        "cost_type",
        "token_type",
    ],
    limit=1000,
)

for row in rows:
    print(row.starting_at, row.group.model, row.group.token_type, row.cost.amount)
```

`time_bucket_width="1d"` produces the daily split. Each row's day begins at `row.starting_at`, every dimension you grouped by is an attribute of `row.group`, and the cost is in `row.cost.amount`. The `limit` of 1000 sets only the page size.